An engineer who finds that an HTTP client reaches the Claude API over TLS (Transport Layer Security) 1.2 and lacks P-384 has two remedies, and Anthropic's December 18, 2026 announcement asked for one of them to be applied right away. The first is turning on P-384; the second is moving to the newer protocol version. Anthropic recommended the second, and it also announced a future requirement for all Claude API connections: TLS 1.3. The same advice covered proxies.